**Plain Messages API requests from the tool runner**

Inspecting traffic from the Claude SDK's beta tool runner shows that it works on a message thread, the beta feature behind `message-threads-2026-08-12`. To get unthreaded requests, make the choice while creating the runner. Ruby uses `tool_runner(..., thread: false)` and PHP `toolRunner(..., thread: false)`. Java builds `ToolRunnerCreateParams.builder().thread(false)`, and Go sets `BetaToolRunnerParams{DisableThread: true}`. C# calls `ToolRunner(parameters, tools, thread: false)`, TypeScript calls `toolRunner({ ..., thread: false })`, and Python calls `tool_runner(..., thread=False)`.